An inventory bot for a bicycle shop checks stock in two warehouses. Its developer appends each lookup's answer to the conversation the moment it arrives, which felt natural, and has noticed Claude bundling its lookups less often.

That habit is the problem. In the Claude Messages API, one assistant turn can hold several `tool_use` blocks (Claude's tool requests), and all matching `tool_result` blocks belong together in one user message. Separate user messages reduce parallel tool use. In outline:

```json
// Wrong
[
  {"role": "assistant", "content": [tool_use_1, tool_use_2]},
  {"role": "user", "content": [tool_result_1]},
  {"role": "user", "content": [tool_result_2]}
]

// Correct
[
  {"role": "assistant", "content": [tool_use_1, tool_use_2]},
  {"role": "user", "content": [tool_result_1, tool_result_2]}
]
```

The fix is to collect both warehouse answers first, match each to its call with `tool_use_id`, and send them as a single message.